**The logs appeared on screen, but were they kept?**

A developer testing a bash tool integration for the Claude API in Python watches `command=` and `output=` entries go by, then finds no saved history afterward. No file or logging pipeline had been configured as a target, and one of those is needed for retention. The configuration in use was:

```python
logging.basicConfig(level=logging.INFO, format="%(asctime)s %(message)s")
```

Its default destination is `stderr`. While redirecting the entries, the developer should also add identifiers that link each one to its originating request, for example the end user and the call's `tool_use_id`.